**Q: Hand-rolling HTTP for the Claude Tag API is getting tedious. Do the official tools cover it, and what do I type?**

Both the `ant` CLI and the SDK expose this beta API, which is for Claude Enterprise organizations only, and both send `anthropic-version` and `anthropic-beta` for you. In the CLI, the endpoints are under `ant beta:organization:claude-tag`. In the SDK, they are under `client.beta.organization.claude_tag`, with these spellings by language:

- TypeScript: `client.beta.organization.claudeTag`
- C# and Go: `client.Beta.Organization.ClaudeTag`
- Java: `client.beta().organization().claudeTag()`
- PHP: `$client->beta->organization->claudeTag`
- Rust: `client.beta().organization().claude_tag()`

Java and Rust both chain method calls, but the last name differs: `claudeTag()` in Java and `claude_tag()` in Rust. You still supply an Enterprise Admin API key with a Claude Tag scope.